**Q: I'm new to Claude plugins and work in finance. Does Anthropic have a collection for my field, or only the general one I already see?**

Anthropic provides several built-in marketplaces, which are collections of plugins. Knowledge Work is added for you by default, and you can add others, including Financial Services, Life Sciences and Legal:

1. Open Customize and go to the Plugins tab. On the web, claude.ai/customize also works.
2. Click "Add," then select "Add marketplace."
3. Choose Browse Anthropic sources.
4. Click "Add" next to the marketplace you want, such as Financial Services, and then click "Done."